Following a merger, Amara administers laptops for two companies that each keep their own Claude organization. She restricted Claude Desktop logins to the parent company, and now staff from the acquired firm fail at login.

The policy key behind the restriction, `forceLoginOrgUUID`, is available to administrators on Team or Enterprise plans and can accept several organizations. Amara sets it to a JSON array of organization UUIDs, saved as a single string value:

```
["<uuid-1>","<uuid-2>"]
```

The whole array, brackets included, is the text of one string. An account in any listed organization is accepted, and login fails for an account that belongs to none. With an array, no organization is pre-selected during login, unlike with a single UUID. Claude Desktop reads the key at launch, so users quit and reopen the app after the change.